**Q: Our members have Chat and Cowork unified turned on. I take it the unified plugin metrics in Claude's Analytics API describe plugin use in chat conversations?**

No, they describe Cowork sessions. In the Claude organization Analytics API, the `AnalyticsPluginChatCoworkUnifiedMetrics` object records a plugin's use in Cowork sessions that was recorded while members had Chat and Cowork unified turned on. The word "Chat" in the object's name comes from the name Chat and Cowork unified. The object's definition differs from that of the skill counterpart, `AnalyticsSkillChatCoworkUnifiedMetrics`, where `chat` holds a skill's use in chat conversations and `sessions` holds its use in Cowork sessions.